**Reference: tools of the WordPress plugin for Claude**

The marketplace listing for the WordPress plugin for Claude names its tools individually. The names below fall into three groups.

**Content tools**

| Object | Tools |
|---|---|
| Content items | `wpcom-content-items-create`, `wpcom-content-items-delete`, `wpcom-content-items-get`, `wpcom-content-items-list`, `wpcom-content-items-update` |
| Content terms | `wpcom-content-terms-create`, `wpcom-content-terms-delete`, `wpcom-content-terms-get`, `wpcom-content-terms-list`, `wpcom-content-terms-update` |
| Content types | `wpcom-content-types-get`, `wpcom-content-types-list` |

Items and terms each have the same five operations: create, delete, get, list and update. Types appear with two, get and list.

**Domain tools**

| Subject | Tools |
|---|---|
| Attaching and detaching | `wpcom-attach-domain-to-site`, `wpcom-detach-domain-from-site` |
| Details | `wpcom-domain-details` |
| DNS | `wpcom-domain-dns-public-check`, `wpcom-domain-dns-records` |
| Forwarding | `wpcom-domain-forwarding-delete`, `wpcom-domain-forwarding-list`, `wpcom-domain-forwarding-save` |

The forwarding tools use a different set of verbs from the content tools. They end in delete, list and save, and none of the three is named create or update.

**Other tools**

Four further names belong to neither group:

- `docs`
- `wpcom-blocks-allowed`
- `wpcom-change-account-currency`
- `wpcom-checkout-url`

Among all the names on this page, `docs` is the only one without the `wpcom-` prefix.